**Briefing: four cautions for Claude Security full-screen scans**

Anyone who runs `claude-security --tui`, the full-screen mode of the Claude Security plugin's scan command, should know these points from the plugin's TUI.md.

**Windows scans are not sandboxed.** There the command is given `--no-sandbox` instead of `--provider`, and the scan's agents run commands with the access of the person who started it. The trust model in SECURITY.md is to be read beforehand.

**Stopping is final.** A scan that has been stopped cannot be continued and usually leaves no report. While it runs, `q` asks for confirmation, with `y` to stop and `n` to carry on. Pressing `Ctrl+C` two times stops the scan.

**One `Ctrl+C` is enough once the view is off.** The message "The full-screen view is off", followed by lines of text, has three possible causes: Node.js is missing or too old, the plugin's path contains a `*`, or the view stopped on an error. The scan keeps going, but a single `Ctrl+C` now ends it. Before the next scan, check `node --version` and the plugin's path. Text lines with no message point elsewhere: output goes to a pipe or file, input comes from one (with `--yes`), or `TERM` is `dumb` or unset on Linux. The remedy is to drop pipes and redirects and, on Linux, run `export TERM=xterm-256color`.

**Reports can retain secrets.** A finding titled "Not shown: the report can still hold credential values" signals that the step that removes credentials did not complete. Do not share the report files until every password, key and token has been removed.